**`--agents` input forms in Claude Code 2.1.281**

`--agents` is a Claude Code option that was improved in version 2.1.281. Alongside inline JSON, it now accepts the path to a JSON file, and that form is used with `-p`. The same release relaxed one more rule for the option: an empty `prompt` is allowed.